`execution_identity` names the execution principal for the runs of a Managed Agents agent, meaning the identity those runs execute under. The field is always present on the agent object returned by the Claude API's `POST /v1/agents`, a beta endpoint that needs the `managed-agents-2026-04-01` beta header. It takes one of two shapes: an AWS IAM role with that role's ARN, or the Anthropic-managed service account, which appears when runs carry no customer-named principal.

```json
{"type": "aws_role", "role_arn": "<the IAM role's ARN>"}
```

```json
{"type": "service_account"}
```